Priyanka administers laptops for a logistics company. Months ago she set up Claude Code's managed settings so that they would stay in force beside the company's Enterprise Admin Console, and now her team wants that arrangement undone.

She starts in the managed settings on the computers. Her organization's ID appears in either `forceLoginOrgUUID` or `allowedAdminConsoleOrgUUIDs`, and she removes it from whichever one holds it. Where her organization's ID is the only ID in the setting, she deletes the whole setting. Next she checks for `enforceAnthropicSignIn` and removes it if she had set it.

These two edits are the first steps of the removal for Claude Code in the terminal. Two more follow: deciding whether `parentSettingsBehavior` stays on each machine, and asking developers to run `claude auth logout` in their terminal.